# Finance Q&A: Accounting for Linked Billing Charges

Under linked billing, a beta Claude Console feature, a third-party app makes Claude requests for an organization and the cost goes to that organization's account.

**Who charges us for the Claude usage?**
Anthropic does. The app doesn't bill linked usage, although it bills its own subscription separately if it has one.

**Which funds does the usage draw on?**
It can be paid from credit you've purchased (your prepaid balance), your invoice if you're billed monthly, billing corrections from Anthropic, and credits written into your agreement. Anthropic may update this list as its credit programs change.

**Why did our purchased balance drop while the promotional balance didn't move?**
Some promotional credits aren't usable for linked usage, so this pattern can occur.

**What happens if no funds are available?**
The app's requests may be refused when nothing on the account can pay. A new purchase can take some time to apply after you add funds.

**Where do we see cost by app?**
The Linked platforms page in the Console lists each linked app and what it has cost this month. Spend limits and unlinking are handled there too.

**Why did an app exceed its monthly spend limit?**
The limit isn't an exact cutoff. The request that crosses it still gets served, and calls already underway run to completion, which can leave the total a little over.

**Why doesn't the amount counted toward the limit match the invoice?**
Usage is counted at list price and includes both tokens and web searches. That amount can differ from what appears on your invoice.